A renewal brief should exist before the vendor's account executive books the call. Claude Cowork can handle this on a weekly cycle: each Monday at 9am it checks the contracts spreadsheet for vendors renewing within 60 days, runs the Operations plugin's `/vendor-review` skill on each vendor's folder, and saves the brief to `Procurement/<vendor>-renewal-<year>/`. This is a scheduled task, which a user creates either from Scheduled in the Cowork sidebar or by starting a prompt with `/schedule`.